The owner of a growing injury practice asks her bookkeeper whether any firm has reported higher income after speeding up its paperwork, or only saved hours. One example appears in Anthropic's case study of EvenUp, a startup whose AI platform for personal injury firms uses Claude models for reading, extraction and reasoning. An Oregon law firm using EvenUp saw its drafting turnaround fall from months to days. The firm's team also reported that revenue had grown 400% in one year. The bookkeeper should pass both figures along with their limits: they describe a single firm, and the revenue number is the Oregon team's own report.